**A valid key without the right permission**

Nadia, a financial systems developer, is handed an existing admin key and asked to pull estimated cost for all of her agency's organizations. The call is refused with a 403 error showing `missing_scope` for `read:analytics`.

What she needs is a tenant usage key, a beta feature of Claude for Government that reads usage and estimated cost across a tenant's organizations through the Analytics API. The fix for this error is to create a key with **Usage and cost reports** selected. With the **Tenant usage keys** setting on, a tenant administrator does the following in the tenant admin portal:

1. Go to **Settings > Admin API keys**.
2. Under **This key can read**, select **Usage and cost reports**.
3. Enter a name and click **Create key**.
4. Copy the key and store it safely before clicking **Done**, because the full key is shown only once.

Nadia then sends the new key in the `x-api-key` header.